A contracts manager at a furniture wholesaler spends most afternoons emailing executives for sign-off, and she wonders whether a new review assistant will ever hear about that or only learn her company's name and deal volume.

The commercial-legal plugin in Anthropic's claude-for-legal repository asks her directly. Its cold-start-interview skill is the setup conversation that writes a team practice profile, and Part 1 of that interview, about the team, ends under the heading "What hurts right now?" Two questions follow. The first is "What's the thing that lands on your desk that makes you groan?" The second asks where the bottleneck actually lives and offers three candidates: review time, negotiation cycles or chasing approvals. Her answer would be the third. The skill tells Claude to ask the Part 1 questions conversationally, one cluster at a time, and to listen for what she volunteers beyond the question.